`network.allowLocalBinding` is the setting in Anthropic Sandbox Runtime (srt) that opens local ports on macOS, and on Windows (alpha) the same setting opens loopback, the machine's `localhost` addresses. It is off by default. On Windows it is a property of the install, so the install command carries a flag:

```powershell
npx @anthropic-ai/sandbox-runtime windows-install --allow-loopback
```

The configuration then turns the setting on:

```json
{ "network": { "allowLocalBinding": true } }
```